**Q: Okay, so I want my Claude Code plugin to have an agent, but I'm staring at a blank file. Do I have to write the whole thing by hand, or can a model help me draft it?**

You can do either. The agent-development skill in the plugin-dev toolkit (anthropics/claude-plugins-official) describes two methods for creating an agent, which it defines as an autonomous subprocess that handles complex, multi-step tasks independently. The first is AI-assisted generation: you put a description of the agent you want into a prompt pattern that the skill says was extracted from Claude Code, then convert the result into an agent file with frontmatter. The second is manual creation, in which you choose the identifier, description, model, color and tools yourself, write the system prompt, and save the file as `agents/agent-name.md`.